**Does a system prompt make a Claude Platform offering non-promptable?**

Suppose a shopping assistant built on Claude Platform lets people ask in their own words, and its system prompt tells Claude to reply only with catalog listings. That instruction by itself doesn't establish limited output, because a restriction counts toward classification only if the product enforces it. The same condition covers restrictions on what customers can tell Claude to do. The product controls that enforce these restrictions are called guardrails, and an offering needs them to be classified as non-promptable, meaning that it reliably limits instructions, output, or both.